The tool call test for a Claude Enterprise MCP tunnel involves a member of your organization. That member finds the connector in their connector settings in claude.ai and clicks **Connect** to sign in. Next, the member asks Claude to use one of the connector's tools. Within 2 minutes of that call, you read the log of the tunnel's proxy, `mcp-proxy`.